**Taking full control of the Agent SDK system prompt**

Of the four ways to customize Claude in the Claude Agent SDK, only one lets you write the whole system prompt, and it is also the only one that drops what the `claude_code` preset provides. Tool guidance from that preset disappears unless you write it in, and safety instructions are your job to supply. CLAUDE.md, output styles and `append` all keep both. The method with complete control is a custom string passed as `systemPrompt` in TypeScript or `system_prompt` in Python:

```python
from claude_agent_sdk import ClaudeAgentOptions

options = ClaudeAgentOptions(
    system_prompt="<your prompt, with the tool guidance and safety rules your agent needs>"
)
```